**Does block order matter inside the message that returns tool output?**

It does. In a Claude API `user` message carrying tool results, the `tool_result` blocks come first and any text follows all of them. This ordering causes a 400 error because the text leads:

```json
[
  { "type": "text", "text": "Here are the results:" },
  { "type": "tool_result", "tool_use_id": "toolu_01" }
]
```

This one is correct when the assistant turn called only client tools, meaning tools that your code runs:

```json
[
  { "type": "tool_result", "tool_use_id": "toolu_01" },
  { "type": "text", "text": "What should I do next?" }
]
```

One case forbids even trailing text. If the same assistant turn also called a server tool that has no result block yet, the message must contain `tool_result` blocks and nothing else.